When a connector is missing, Anthropic's privacy-legal plugin has a fallback written down for it. If scheduled tasks are unavailable, the policy-monitor sweep for policy drift happens only on demand. If Slack is absent, breach and triage notifications appear inline and are not posted. If Drive or SharePoint document storage is not connected, outputs stay local and policy-monitor is limited to direct-query mode. Running `/privacy-legal:cold-start-interview --check-integrations` refreshes each status. These three rows make up the "Available integrations" table of the plugin's practice profile template in the claude-for-legal repository.